A bug report arrives for a command-line tool that summarizes pull requests using the Claude API. The tool's author wants a `--verbose` flag that prints the full reply, and her first attempt prints a dozen struct fields one after another, still missing anything the Go types don't cover.

One method in the Anthropic Go SDK does the whole job. Calling `RawJSON()` on a response struct returns the raw JSON of the entire response as a string.

```go
message, err := client.Messages.New(context.TODO(), anthropic.MessageNewParams{
	MaxTokens: 1024,
	Messages: []anthropic.MessageParam{
		anthropic.NewUserMessage(anthropic.NewTextBlock("Summarize this change.")),
	},
	Model: anthropic.ModelClaudeOpus5_6,
})
if err != nil {
	panic(err)
}
fmt.Println(message.RawJSON())
```

When she later needs just one property, narrower calls exist: `message.JSON.ID.Raw()` for a defined one and `message.JSON.ExtraFields["my_field"].Raw()` for an undefined one. Status codes and headers come from `option.WithResponseInto()`.